Luis, a marketing manager, decided that Claude's replies in the campaign channel should be shorter. He changed the channel's rules, went back to the thread he had been working in all morning, and saw no difference.

In Claude Tag, channel instructions are the rules a person writes for a channel, and they are edited on the channel's settings page. The way in is the Configure link, which appears under any Claude reply. Edits to the instructions apply to new threads, which explains what Luis saw: his morning thread began before the change.

To test properly, he selects Configure under a Claude reply, confirms the new wording on the settings page, then starts a fresh thread and gives Claude a typical campaign request. That new thread shows whether the instruction works as he intended.